Priyanka administers her company's Claude Tag setup. A network rule she created months ago points at the wrong host, and her instinct is to delete it and build a fresh one. Her inventory spreadsheet tracks each rule by ID, though, so a replacement would mean editing those records too.

She can change the rule in place with Update Bundle Domain, a beta endpoint among the Claude API's organization Claude Tag endpoints. A Bundle Domain is one network rule belonging to a Bundle. The endpoint modifies an existing one, and the rule keeps its identifier, so her spreadsheet entry stays valid.

```
POST /v1/organizations/claude_tag/bundles/{bundle_id}/domains/{domain_id}
```

The method is `POST`. Priyanka fills in the Bundle's `capp_` identifier and the rule's `apr_` identifier, then puts only the fields she wants changed in the JSON body.